**Is there a complete Python helper that tries Claude fast mode, drops to standard speed when rate limited, and still survives server errors?**

This one, built on the Anthropic Python SDK, covers all three:

```python
client = anthropic.Anthropic()


def create_message_with_fast_fallback(max_retries=0, max_attempts=3, **params):
    try:
        return client.with_options(max_retries=max_retries).messages.create(**params)
    except anthropic.RateLimitError:
        if params.get("speed") == "fast":
            del params["speed"]
            return create_message_with_fast_fallback(max_retries=max_retries, **params)
        raise
    except (
        anthropic.APIStatusError,
        anthropic.APIConnectionError,
    ) as error:
        if isinstance(error, anthropic.APIStatusError) and error.status_code < 500:
            raise
        if max_attempts > 1:
            return create_message_with_fast_fallback(
                max_retries=max_retries, max_attempts=max_attempts - 1, **params
            )
        raise


message = create_message_with_fast_fallback(
    model="claude-opus-5-5",
    max_tokens=1024,
    messages=[{"role": "user", "content": "Hello"}],
    speed="fast",
    max_retries=0,
)
```

With SDK retries off, a rate limit error on a fast request removes `speed` and tries again; on a non-fast request it propagates. Status errors below 500 are re-raised. Remaining status errors and connection errors are resent until `max_attempts`, 3 here, runs out.